# Worked example: reading two turns that used a refusal fallback

A chat application written with the TypeScript SDK sends each turn to Claude Fable 5.2 on the Claude API. It enables the beta server-side refusal fallback, which re-runs a policy-declined request on a second model during the same call. Here `messages` is the conversation so far.

```typescript
const response = await client.beta.messages.create({
  model: "claude-fable-5-2",
  max_tokens: 16000,
  betas: ["server-side-fallback-2026-07-01"],
  fallbacks: [{ model: "claude-opus-4-8" }],
  messages,
});

for (const block of response.content) {
  if (block.type === "fallback") {
    console.log(`${block.from.model} declined; ${block.to.model} continued`);
  }
}

const fallbackRan = (response.usage.iterations ?? []).some(
  (entry) => entry.type === "fallback_message",
);
if (fallbackRan && response.stop_reason !== "refusal") {
  console.log(`Served by ${response.model}`);
}
```

**A turn with a switch.** Suppose that `claude-fable-5-2` declines mid-stream and `claude-opus-4-8` completes the answer. One model ran and declined, so the content holds one `fallback` block, and the loop prints both names from `from.model` and `to.model`. The bill has two parts: the mid-stream decline at normal rates, and the rescue at the rates of `claude-opus-4-8`. The API applies cache repricing automatically.

**A sticky turn.** Suppose next that the fallback model serves a turn whose content has no `fallback` block, as is the case on sticky turns. The loop prints nothing. The `fallback_message` entry in `usage.iterations` still reveals that the fallback ran, and `response.model` names the serving model.

The `stop_reason` condition is needed in both cases. A fallback model can itself refuse, so `fallbackRan` alone does not show that an answer was delivered.